Two teams at a podcast-hosting company want an SDK helper to execute their functions when Claude asks for them. The show-notes team calls the Messages API through the Claude API. The archive team runs Managed Agents on Claude Platform on AWS, and it suspects that it will be left without a helper.

Both teams are covered. The SDK tool runner, which runs a developer's tools when Claude calls them, is supported with the Messages API and with Managed Agents on both the Claude API and Claude Platform on AWS. The status is beta in each case, and all models are included.

The helper's job differs by API. With the Messages API, the tool runner handles the agentic loop. With Managed Agents, the Python, TypeScript and Go SDKs offer a session tool runner that executes tools for a session's custom tool calls, while the session runs the agent loop.